**Where do I put `is_error` when my tool is a decorated function? It only returns a string, so I can't find a slot for the flag.**

There is no slot because you don't set it. The `is_error` flag marks a failed `tool_result` in a hand-written Claude loop. Under the Python SDK's tool runner (`client.beta.messages.tool_runner()`, on the beta client), a `@beta_tool` function reports failure by raising an exception, and the runner does the error wrapping internally. An event-creation tool that caps invitations contains just this check in its body:

```python
if attendees and len(attendees) > 10:
    raise ValueError("Too many attendees (max 10)")
```

Here `attendees` is the function's optional list of email addresses. When the check passes, the function returns its normal string result.